Imagine an Agent Skill on Claude Platform with two bundled reference files, one that Claude rereads many times and one that it never opens. The heavily used material is a candidate for a move into `SKILL.md`, the Skill's main instruction file. The untouched file has two possible explanations: it might not be needed, or the main instructions might point to it poorly. The first pattern is called overreliance on certain sections, and the second is called ignored content.